A code-review bot is moving from Claude Opus 5 to Claude Opus 5.6, and its maintainer wants the requests to ask for the same depth of reasoning as before. The bot's Python code never specified any such setting.

The control on the Claude API is `output_config.effort`, which governs thinking depth on Claude Opus 5.6, Claude Sonnet 5.6 and Claude Opus 5.5. Its default differs across the migration: those three models start at `medium`, while Claude Opus 5 starts at `high`. Changing only the model name therefore moves the bot down from `high` to `medium`. Stating the value explicitly keeps the earlier setting:

```python
response = client.messages.create(
    model="claude-opus-5-6",
    max_tokens=16000,
    output_config={"effort": "high"},
    messages=[{"role": "user", "content": "Review this diff for bugs."}]
)
```